A terminal assistant that streams from the Claude API in Python should display each token right away and should wait only as long as suits its purpose. The waiting side is addressed by setting timeouts, with values chosen to fit the application. The display side is addressed by flushing every print of streamed text, which means always passing `flush=True` to `print()`.

```python
with client.messages.stream(
    model="claude-opus-5-6",
    max_tokens=64000,
    messages=[{"role": "user", "content": "Hello"}]
) as stream:
    for text in stream.text_stream:
        print(text, end="", flush=True)
```